**I'm looping over messages from `query()` in the TypeScript Claude Agent SDK and can't find token counts on the assistant message itself. Where are they hiding?**

Look one level down. In the TypeScript Agent SDK, an assistant message wraps a nested `BetaMessage`, which you reach through `message.message`. That inner object holds both the ID and the `usage` object for the step, meaning one request/response cycle within the `query()` call:

```typescript
const id = message.message.id;
const inputTokens = message.message.usage.input_tokens;
const outputTokens = message.message.usage.output_tokens;
```

Keep the ID if you add up tokens. When Claude uses several tools in one turn, all the messages of that turn carry the same ID, so count each ID once.